**My teammate sees Access bundles and GitHub repositories cards on our channel's Claude settings page, and I don't. Are we looking at different pages?**

It's most likely the same page with different roles. On a channel's Claude Tag Configure page, the **Tools and access** tab shows **Connections**, any allowed domains, and the **Plugins** card. Someone who has been made a channel manager for that Slack channel also gets two more cards on the tab, **Access bundles** and **GitHub repositories**, and can edit both. Your teammate has probably been made a channel manager for this channel and you haven't. The page is on claude.ai and opens from the **Configure** link in a Claude reply's footer or through `@Claude !configure`.